**Hints for tools that modify their environment**

When a custom tool in the Python Agent SDK is not read-only (`readOnlyHint` is `False`), two further hints describe its changes. If calling it again with identical arguments does nothing more, set `idempotentHint=True`; the default is `False`. Whether it may make destructive updates is expressed by `destructiveHint`, which starts at `True`. For a tool with `readOnlyHint=True`, neither carries meaning. Both live on `ToolAnnotations` and are hints rather than something to build security decisions on.

```python
from claude_agent_sdk import ToolAnnotations

hints = ToolAnnotations(destructiveHint=False, idempotentHint=True)
```